A data analyst's charting tool sometimes renders a garbled plot. Her workaround is a `RuntimeError` with a long sentence describing the mess, but she wants Claude to receive the broken chart itself.

A plain Python exception can't carry it: the Anthropic Python SDK sends the exception's `repr()` to the model as a text error. `ToolError`, imported with `from anthropic.lib.tools import ToolError`, accepts content blocks, which are typed pieces of content such as `{"type": "text", ...}` and `{"type": "image", ...}`. Raising it with a list of blocks from her `@beta_tool` function puts an image or other structured content into the error response.

There is one exception. When a `ToolError` comes from a browser toolset or a computer toolset, the SDK's classes for driving a real browser or a desktop, only its text blocks are sent. In those toolsets, the explanation of the failure has to be in text.